**Q: I always figured that clearing a Security posture attestation removes every trace of who made it. Is that correct?**

Not necessarily. The Activity Feed can hold its own record of who attested to a security control, separate from the attestation stored for the Security posture page in claude.ai.

That feed record survives four events: clearing the attestation, replacing it, deleting the account, and deleting your organization. None of them removes it.

Its contents are limited in one respect. The Activity Feed record never includes the comment, which is the written answer saved with the attestation. After a clear, then, the feed can still show who attested, but it does not hold what that person wrote as an answer.